"The agent asked for an approval this bridge doesn't handle" appears in the Chat SDK × Claude Managed Agents quickstart after the agent config has been edited to include an `always_ask` tool or a custom tool. The bridge, the code that forwards session events to the chat, has no approval surface, so the session stays parked waiting for a confirmation. Fix the config by using `always_allow`, or build the `user.tool_confirmation` round-trip. Then start a new chat, because the stuck conversation stays stuck.